Each tool call in Claude Code costs an extra chain of hooks on machines where the organization security mod is seated, since the engine raises an event as soon as any loaded plugin listens for this one. A rollout flag removes the chain when the built-in copy holds the only hook that could run, the check succeeds, and no `user`-tier module is loaded. If the check fails, the chain runs and the mod's `.catch` sees the failure, unless that copy was unloaded or replaced meanwhile, in which case the failure escapes. The event is `tool.check`, and the mod is `sec-default`.